Most of Daniel's customer portal sits behind a login, and its checkout takes several steps. As the QA engineer, he needs a security scan that signs in properly, follows that workflow and stays away from a few pages.

The Scan Configuration skill of the NightVision plugin, in the Claude plugin marketplace, helps set up DAST (Dynamic Application Security Testing) scans. It creates targets and manages projects. For the login, it configures authentication in one of three ways: Playwright, headers or cookies. For the multi-step checkout, it records HTTP traffic, which the listing names as the approach for complex workflows. For the pages to avoid, it defines scope exclusions.

With the NightVision CLI installed and authenticated by API token, Daniel can invoke the skill directly with `/scan-configuration`.